Claude Tag's memory files hold what Claude records as it works in Slack, and they can be read and removed. An Owner opens them from the ⋯ menu on a workspace's or channel's page, using `View memory files`, and can edit or delete them there. Anyone in a channel can also ask Claude Tag what it remembers and tell it to update or forget an entry.